Kwame maintains build machines for a game studio and hasn't updated them in a while. A gameplay programmer forwards him a GitHub comment saying that Claude can't begin because the machines' software is too old.

The programmer was trying to use PR Steward, the Claude Code feature that works on pull requests, in a self-hosted environment. The comment reads `PR Steward hasn't started: the self-hosted runners it would run on need Claude Code 2.1.317 or newer`.

The job belongs to whoever runs the self-hosted environment, which here is Kwame. He updates its runners so that they have Claude Code 2.1.317 or newer. Once that is done, the programmer goes back to the pull request and comments `@claude steward` to start PR Steward.